**Device checks with the Zoom Probe SDK: the Diagnostic Page Pattern**

Anthropic's knowledge-work-plugins repository on GitHub contains a partner-built Zoom plugin, a Claude plugin for planning, building and debugging Zoom integrations. Its probe-sdk skill includes a JavaScript example titled "Diagnostic Page Pattern", which tests a user's camera, microphone and speaker with the Zoom Probe SDK.

The example imports the SDK's `Prober` class and creates one instance at module level, which both of its exported functions share:

```javascript
import { Prober } from "@zoom/probesdk";

const prober = new Prober();
```

The first exported function is the async `runDeviceChecks(videoCanvas)`. It works through a fixed sequence. It asks for media permission, enumerates the devices, chooses IDs for a camera, a microphone and a speaker, diagnoses audio, and then diagnoses video. When it reaches the end, it returns `{ ok: true, devices: devices.devices, audioResult, videoResult }`.

The two opening steps can stop the sequence. Permission comes from `await prober.requestMediaDevicePermission({ audio: true, video: true })`, and the device list comes from `await prober.requestMediaDevices()`. If either result has an `error` property, the function exits early with `ok: false`, the error, and a `stage` value of `"permission"` or `"devices"` that names the step that failed.

The second exported function handles teardown. The example's notes say, "Always release media streams when diagnostics are complete," and the function does this in two calls, releasing the stream before cleaning up the prober:

```javascript
export function cleanupStream(stream) {
  prober.releaseMediaStream(stream);
  prober.cleanup();
}
```